On a university admissions site, a student developer has added the script for Zoom's assistant and written code to open the chat on the very next line. Reviewing her own work, she wonders whether something belongs between loading the script and using it.

Something does. In the Zoom Virtual Agent web lifecycle described by the virtual-agent skill of the Zoom plugin, a partner-built Claude plugin for Zoom integrations, a waiting step follows the injection of the script with the API key and env. The skill names two ways to wait:

```text
zoomCampaignSdk:ready
waitForReady()
```

The page waits for `zoomCampaignSdk:ready` or uses `waitForReady()`. Registering event listeners comes after that, and control calls such as `open` come after the listeners. Her fix is to move the call that opens the chat until after the readiness step and the listener registration.